**Q: Building a model picker for our app. Is sandboxed code execution an Opus-only thing, or can I enable it for other Claude families?**

It extends well beyond Opus. The Claude API's code execution tool supports these models:

- Fable: `claude-fable-5-2`, `claude-fable-5-1`, `claude-fable-5`
- Mythos: `claude-mythos-5-2`, `claude-mythos-5-1`, `claude-mythos-5`, `claude-mythos-preview`
- Opus: `claude-opus-5-6`, `claude-opus-5-5`, `claude-opus-5`, `claude-opus-4-8`, `claude-opus-4-7`, `claude-opus-4-6`, `claude-opus-4-5-20251101`
- Sonnet: `claude-sonnet-5-6`, `claude-sonnet-5-5`, `claude-sonnet-5`, `claude-sonnet-4-6`
- Haiku: `claude-haiku-5-5`, `claude-haiku-4-5-20251001`

Each of them accepts all three current tool versions. Your picker should account for one limitation: programmatic tool calling and REPL state persistence aren't available on Claude Haiku 4.5, so the newer tool versions behave like `code_execution_20250825` on that model.